### What an AWS timeout looks like on each step of Claude Code's Bedrock wizard

Timeouts to AWS surface differently depending on where you are in Claude Code's Bedrock setup wizard. On the model pin step you get no timeout text; a model is labeled `unreachable` in its place. On the credential verification step you get a message. A call that exceeds the 60-second default limit yields `Timed out after 60s waiting for AWS`, while one stalled request that fails on its own per-request timeout produces `A request to AWS timed out. Check your network and proxy settings, then try again.`